# Predict the outcome: five exercises for the Anthropic TypeScript SDK

Decide what happens before reading each answer.

**1.** A tool built with the beta helper `betaZodTool` executes `throw new Error("Disk full")` inside its `run` function.

*Answer:* The message becomes a text content block for the model. Throwing `ToolError` is the dedicated way to report a tool failure, and it takes a string or text blocks only.

**2.** A resource read from a Model Context Protocol (MCP) server is placed in a user message with a beta MCP helper:

```typescript
const resource = await mcpClient.readResource({ uri });
const content = [
  mcpResourceToContent(resource),
  { type: "text", text: "Summarize this document" }
];
```

*Answer:* Claude receives the resource beside the instruction, provided that the Claude API supports the value. Otherwise the helper throws `UnsupportedMCPValueError`.

**3.** A resource whose MIME type failed in exercise 2 goes to `anthropic.files.upload({ file: mcpResourceToFile(resource) })`.

*Answer:* The conversion works, because `mcpResourceToFile()` accepts any MIME type.

**4.** A developer building a Message Batch, which submits several requests together, asks which special fields belong in `params`.

*Answer:* None do. Each object in `client.messages.batches.create({ requests })` has a `custom_id` identifier, such as `"my-first-request"`, and `params` identical to those of the standard Messages API.

**5.** A batch shows `processing_status === 'ended'`, and this loop runs:

```typescript
const results = await client.messages.batches.results(batch.id);
for await (const entry of results) {
  if (entry.result.type === "succeeded") {
    console.log(entry.result.message.content);
  }
}
```

*Answer:* It prints the message content of every entry whose result type is `"succeeded"` and skips the rest. The `'ended'` status is the signal that processing is done and results can be read.